An IT administrator is preparing laptops for a new group of Java developers, some on macOS and some on Linux. The developers have asked for Java code intelligence in Claude Code, and he needs to know what must be on each machine first.

The Java LSP (Eclipse JDT.LS) plugin for Claude Code has two requirements: Java 17+ (JDK) and the `jdtls` binary. The plugin integrates the Eclipse JDT Language Server with Claude Code, and both requirements apply on macOS and on Linux. On the macOS laptops, `jdtls` is installed via Homebrew:

```
brew install jdtls
```

On the Linux laptops, he installs `jdtls` through the system's package manager. With the requirements met and the plugin installed, the language server activates automatically when developers work with `.java` files.